Consider an agent that runs bash commands and also calls a shipping-rate function that you wrote. After migration from a Messages API loop, the bash commands execute by themselves in the session sandbox, because bash work is handled there by the built-in tools. The shipping-rate function is a custom tool: you describe it with JSON Schema, and your client still has to run it. Claude Managed Agents (beta) tells the client when to do so by emitting `agent.custom_tool_use`.